**Some of the key-creation events in our Claude compliance feed name a user or service account and some don't. Is data being dropped?**

No, that difference is expected. On a `platform_api_key_created` activity from the Claude Compliance API (`GET /v1/compliance/activities`), the fields `principal_id` and `principal_type` describe an identity-linked API key, meaning a key that acts as a particular identity. Both fields are absent for keys that are not linked to an identity.

When the key is linked, `principal_id` holds the tagged ID of the user (such as "user_01HX...") or the service account (such as "svac_01HX...") that the key acts as. `principal_type` gives the kind of identity, and its possible values are "user", "service_account" and "unspecified". For a service account key, the pair reads:

```json
{"principal_id": "svac_01HX...", "principal_type": "service_account"}
```